`BetaDeletedPluginInstallationSetting` is the object returned when the Claude API's Remove Plugin Installation Setting endpoint succeeds (Plugins API, Claude Enterprise organizations only). It confirms that one target's installation setting was removed and names the Plugin and the target in place of an ID. Its fields are `type`, always `plugin_installation_setting_deleted`; `plugin_id`, the Plugin's ID; and `target`, whose setting was removed.

```json
{
  "plugin_id": "plugin_01JyHfbRkZvD1gW7oTqXc3Ne",
  "target": {
    "type": "organization"
  },
  "type": "plugin_installation_setting_deleted"
}
```